`[PENDING]` markers and a top comment beginning `<!-- SETUP PAUSED AT:` identify a partial config left by an interrupted setup; `[PENDING]` is a different marker from `[PLACEHOLDER]`. The file is `~/.claude/plugins/config/claude-for-legal/ai-governance-legal/CLAUDE.md`, saved when a user says "pause," "stop" or "let me come back to this" during setup of Anthropic's ai-governance-legal plugin (claude-for-legal repository). On the next run of `/ai-governance-legal:cold-start-interview`, the skill directs Claude to ask "Pick up where we left off, or start over?" and to leave answered questions alone.